A headcount of 779,000 people appears in one Global Premier listing on the Service partners page of the Claude marketplace. The firm behind that figure says its professional services work spans strategy, consulting, technology and operations, and is aimed at helping enterprises reinvent themselves with AI, cloud and digital technologies. That self-description belongs to Accenture.